# How to replace an outdated file without starting a new session

Suppose an agent in Claude Managed Agents (beta, header `managed-agents-2026-04-01`) is working from a price list that has since been corrected. The session resources API adds and removes files after a session has been created, so the swap can happen in the running session. These steps use the Python SDK and the Files API, with `session` holding the existing session. On Amazon Bedrock, sessions get files without the Files API.

**1. Find the old resource.** A resource is an item attached to the session, and each one has its own `id`. List them with `GET /v1/sessions/{session_id}/resources`:

```python
listed = client.beta.sessions.resources.list(session.id)
for entry in listed.data:
    print(entry.id, entry.type)
```

From a terminal, `ant beta:sessions:resources list` does the same job.

**2. Remove it.** Call `DELETE /v1/sessions/{session_id}/resources/{resource_id}`. The ID to supply is the resource ID that came back when the file was added or listed. Here `old_resource_id` holds that value:

```python
client.beta.sessions.resources.delete(old_resource_id, session_id=session.id)
```

The CLI form is `ant beta:sessions:resources delete`.

**3. Upload the corrected file.** Uploading comes before mounting, and it yields the file ID.

```python
file = client.files.upload(file=Path("prices.csv"))
print(f"File ID: {file.id}")
```

**4. Attach it to the session.**

```python
resource = client.beta.sessions.resources.add(
    session.id,
    type="file",
    file_id=file.id,
)
print(resource.id)  # "sesrsc_01ABC..."
```

Keep `resource.id`. A later removal of this file needs it, although listing the resources returns it again.